A bike-repair chatbot written in Go currently glues the earlier exchange into one long string with "Customer:" and "Bot:" labels, then sends it as a single question. The developer would like real turns.

With the Anthropic Go SDK, a multi-turn conversation is a growing `[]anthropic.MessageParam` slice that is sent in full on every call. After a reply arrives in `message`, its `ToParam()` method converts it into a form that can join the history. The customer's next line follows as a new user message:

```go
messages = append(messages, message.ToParam())
messages = append(messages, anthropic.NewUserMessage(
	anthropic.NewTextBlock("The chain still slips in the lowest gear."),
))

message, err = client.Messages.New(context.TODO(), anthropic.MessageNewParams{
	Model:     anthropic.ModelClaudeOpus5_6,
	Messages:  messages,
	MaxTokens: 1024,
})
if err != nil {
	panic(err)
}
```

The order matters: the assistant's response is appended first, the new user message second, and then the whole slice goes to `client.Messages.New` again.